Wrapping every SDK call in three layers of adapters seemed prudent to a solo developer building a car-wash loyalty app in .NET. He expects the library he uses for the Claude API to change shape constantly, and the wrappers now outnumber the features.

The Anthropic C# SDK (the `Anthropic` NuGet package) states a different aim: backward compatibility is taken seriously so that developers can rely on a smooth upgrade experience, and releases generally follow SemVer conventions. The promise has limits. A minor version may still carry backward-incompatible changes of two kinds: changes to internals that are technically public but not intended or documented for external use, and changes not expected to impact the vast majority of users. He can call documented methods such as `client.Messages.Create` on an `AnthropicClient` directly and test the app after each update.